**The tool search entry stays non-deferred**

`tool_search_tool_regex_20251119` and `tool_search_tool_bm25_20251119`, the two variants of the Claude API's tool search tool for Claude 4.5 and later models, must never be given `defer_loading: true`. That flag holds a tool out of context until a search finds it, and it is meant for the other tools in the catalog. The search entry itself needs only a type and a name:

```json
{
  "type": "tool_search_tool_regex_20251119",
  "name": "tool_search_tool_regex"
}
```